**When hooks in `.claude/settings.local.json` do not load**

A Python Claude Agent SDK agent whose options list only `["project"]` as setting sources will not load hooks that are configured in `.claude/settings.local.json`. That gitignored file belongs to a separate source, and an explicit list has to name it. The fix is to add `"local"` next to `"project"` in the `setting_sources` option of `ClaudeAgentOptions`:

```python
ClaudeAgentOptions(
    cwd="chief_of_staff_agent",
    setting_sources=["project", "local"],
)
```